Two freelance translators share an office. One pays for Claude's Max plan and the other for Pro. They have read that Claude's browser panel now saves conversations and carries them over to other devices, and each asks whether she can use it yet.

The feature is the new Claude in Chrome side panel, which Anthropic turned into a Claude Cowork session. When Anthropic announced it, the panel was available on three plans: Ultra, Max, and Team. It was rolling out to Pro. The translator on Max therefore had access at that point, while her colleague on Pro was part of a rollout still in progress. Enterprise plans work differently: they start with Claude in Chrome turned off, and an admin can switch it on.